Required registration of processing, under the oversight of the Information Regulator, is what sets South Africa's privacy law apart, according to the compliance-check skill in Anthropic's legal plugin; that law is POPIA. A GDPR-like regime that calls for appointing a Data Protection Officer and is enforced by the National Data Protection Authority, or ANPD, is how the same skill characterizes Brazil's law, LGPD. These summaries assist legal workflows, and the skill asks that current requirements be checked with authoritative sources.